Ambiguous is a workspace of 17 productivity apps that uses the term "AI coworker" for an AI member of a team. Its plugin listing in the Claude marketplace says two things about how such a coworker fits in. First, each AI coworker has its own identity. Second, it works in the same apps and on the same data as the rest of the team.